Some developability properties of a binder design need only its sequence, while others, such as residue exposure and interface membership, need a structure and are calculated on their own. The sequence-only group consists of cysteines, A280, candidate protease sites, hydrophobic and charged windows, isoelectric point (pI) with net charge, and motif counts with their positions. In the Binder Gauntlet skill from Anthropic's anthropics/life-sciences repository, all of these arrive in a single table produced by `scripts/sequence_profile.py`.